**Entering text in a browser page with the Claude beta Messages API**

To put a literal string wherever the page's focus currently is, the browser toolset of the Claude beta Messages API has a tool named `type`. A call must carry the characters to enter in a string field called `text`, and it may add a `tab_id` to choose a tab. The object that holds these two fields is `BetaBrowserTypeInput`.

```
BetaBrowserTypeInput
  text: string
  tab_id: optional string or null
```